`{"type": "computer_toolset_20260801"}` is the complete tool entry for computer use with Claude Opus 5.6 on the Claude API. The earlier version's beta header, such as `computer-use-2025-11-24`, is dropped. So are `name`, `display_width_px` and `display_height_px`, which the `computer_20251124` tool carried. In the Python SDK, `client.messages.create` takes over from `client.beta.messages.create`:

```python
client.messages.create(
    model="claude-opus-5-6",
    max_tokens=4096,
    tools=[{"type": "computer_toolset_20260801"}],
    messages=[{"role": "user", "content": "Open the display settings."}],
)
```